SDK-based context compaction (`compaction_control` in the Claude Agent Python SDK) summarizes conversation history when token usage crosses a threshold. As described in the November 24, 2025 Claude Cookbook tutorial, it does not work optimally with server-side sampling loops, such as server-side web search tools. Cache tokens accumulate across those loops and can trigger compaction prematurely, based on cached content rather than actual conversation history. The tutorial says to avoid compaction in these workflows until the limitation is addressed. Client-side tools work best with it, and Opus 4.6 is better served by server-side compaction.